Counter staff at a car-rental company ask a Claude-based helper about rental terms. Its developer marked those terms for reuse, yet `cache_read_input_tokens`, the usage field that counts tokens retrieved from the cache, remains zero.

Several basic checks for Claude prompt caching apply:

- **Identical content:** the cached sections must be the same in every call.
- **Marker position:** with explicit breakpoints, meaning `cache_control` placed on individual content blocks, the markers must sit in the same locations each time.
- **Timing:** calls must arrive within the cache lifetime, which is 5 minutes by default.
- **Length:** the cached prefix must reach the minimum number of tokens, and that minimum depends on the model and the platform.

At a small branch where questions arrive ten minutes apart, timing is the first suspect. If the terms are brief, length deserves a look too.